**When to use a subagent in Claude Code**

A subagent in Claude Code is an isolated worker that has its own context. Use one when you need context isolation or when your context window is getting full. The subagent might read dozens of files or run extensive searches, yet the main conversation receives only a summary. Because its work does not consume the main context, a subagent also fits cases where you don't need the intermediate steps to remain visible.